**Refused requests from Anthropic on our S3 roles: should I worry?**

*Every day our IAM roles for Enterprise Frontier Safeguards customer-owned storage refuse some Anthropic requests. I figured any refusal means the setup is broken.*

Many are expected. For customer-owned storage on Amazon S3 (Enterprise Frontier Safeguards is in beta), **Test setup** and Anthropic's daily bucket check send requests in which the external ID or the source identity is wrong or absent. Your roles are required to refuse these.

The case to investigate is different: a role refusing a request that carries your external ID together with a source identity that role accepts. That shouldn't happen, and one possible cause is an AWS organization policy blocking Anthropic.